**`_meta.ui` and hosts without the apps surface**

`_meta.ui` is the metadata through which an MCP app tool points to its widget, as in this line from the scaffold in Anthropic's build-mcp-app skill:

```typescript
_meta: { ui: { resourceUri: "ui://widgets/picker.html" } },
```

The skill notes that widgets are optional at runtime. A host that doesn't support the apps surface simply ignores `_meta.ui` and renders the tool's text content as usual. Because the handler already returns meaningful text or JSON, degradation happens automatically, and Claude sees the data directly. The skill suggests confirming this with MCP Inspector or a host lacking the apps surface.